**Why grouped cost rows can be incomplete**

In the Claude API's legacy Get Cost Over Time report (Claude Enterprise, `read:analytics` key), a dimension with over 100 distinct values loses rows: only a bucket's top 100 groups appear, and no remainder row covers the rest. An ungrouped request, which is the default, gives a single total per bucket. The breakdown can be by `model`, `product`, `speed`, `token_type`, `cost_type`, `context_window`, `inference_geo`, `rbac_group_id`, `slack_channel_id`, `claude_tag_category` or `claude_tag_user_id`, each passed as a value of `group_by[]`.

```
GET /v1/organizations/analytics/cost_report?starting_at=2026-03-01T00:00:00Z&group_by[]=slack_channel_id
```